**`detect-breaking-changes` checks in anthropic-sdk-python CI**

`scripts/detect-breaking-changes.py` and `scripts/detect-breaking-changes` are the two breaking-change checks that CI runs for the Anthropic Python SDK. The first flags public symbols removed since a base. The second checks out the base's `tests/api_resources`, `tests/test_client.py` and `tests/test_response.py`, then runs `./scripts/lint` to see whether the old tests still type-check against the branch. The base is the `breaking-change-baseline` tag when the repository has one, otherwise `main`; with neither, the job skips. Neither check sees a changed signature in a hand-written helper, so the contributor must call that out.